# Decision guide: which egress-switch steps apply to your Claude Code runners

Switching Claude Code self-hosted runners to the egress rule of the self-hosted Agent Proxy (public beta) restricts what they can reach. Several steps depend on your setup.

**Do you want a rehearsal?** Use a separate test environment that has its own key and its own proxy.

**Was the proxy already running?** Update all copies of it. Only then update the Claude Code that runners start with.

**Do existing runners need to register directly?**

- *No:* test a single runner next. Apply the rule through a tag, account or pod selector of its own before it starts, supply the proxy's address and hosts entry, and see that it passes the `/healthz` check. At the end of the switch, check the runner's tokens.
- *Yes:* skip the single-runner test, and skip the token check for a runner that registers directly.

**Are the runners in Kubernetes?**

- *No:* the two policy steps below are skipped.
- *Yes:* block pods without the `egress: agent-proxy` label using a NetworkPolicy called `claude-runner-default-deny` in `claude-runners`, with `podSelector: {}` and `policyTypes: [Ingress, Egress]`. Move the orchestrator, any proxy pod and other workloads out of that namespace beforehand, or they lose DNS, the Kubernetes API and the Anthropic API. Then add `claude-runner-default-deny` after the policy name in the policy check of your `spawn-runner` hook, and confirm that no other policy, whether cluster-wide or the network plugin's own, allows these pods more.

**What applies everywhere?** Check the egress rule from a throwaway runner, including the outside firewall and inbound checks. The last check is that a runner started by your `spawn-runner` hook or fleet has a tag, account or labels that the rule selects.